**A 401 that survives every check**

Everything can look correct (token, Entra ID group, enterprise application assignment, OIDC trust or OAuth client) while a Claude for M365 add-in connected to a third-party platform still returns 401. Logging out can help at this point, although it removes saved Outlook conversations. Afterward the user chooses Authorize access, when that option is shown, followed by Continue on the form for their connection type. This procedure is for Microsoft Entra ID sign-in, whose silent renewal may have stopped working.